Occasionally a ferry operator's website publishes "timetable unavailable" even though the agent reported finishing its work. Someone checks a moment later and the file is there.

The cause is timing in Claude Managed Agents (beta). Files that the agent writes to `/mnt/session/outputs/` appear in the Files API list shortly after writing ends, sometimes a few seconds after the session goes `idle`. Idle status alone therefore does not prove that the timetable is listed. The publishing job should repeat the list call after a short delay when the expected file is missing. In Python the call to repeat is:

```python
files = client.beta.files.list(scope_id=session.id, betas=["managed-agents-2026-04-01"])
```

The header shown is required for filtering by `scope_id`, the session ID. Once the timetable appears in the list, its upload is complete and it can be downloaded right away.